Kenji is designing a database table for documents his app uploads to the Claude API, and he needs to know what comes back so he can pick columns.

The Upload File endpoint, `POST /v1/files`, answers a successful request with status 200 and a JSON body. The documented example looks like this:

```json
{
  "id": "file_011CNha8iCJcU1wXNR6q4V8w",
  "created_at": "2025-04-15T18:37:24.100435Z",
  "filename": "document.pdf",
  "mime_type": "application/pdf",
  "size_bytes": 102400,
  "type": "file",
  "downloadable": false,
  "expires_at": "2025-05-15T18:37:24.100435Z"
}
```

From it, Kenji plans text columns for `id`, `filename`, `mime_type` and `type`, timestamps for `created_at` and `expires_at`, an integer for `size_bytes`, and a boolean for `downloadable`, which is `false` in this example.